Kwame inherited six small services that call Claude through one Workspace. None of them says where inference should run, and he doesn't want to patch six codebases just to add the same setting.

A Workspace-level default handles this. In the Claude API's Update Workspace endpoint (beta organization API), `data_residency.default_inference_geo` is the inference geo applied when requests omit the parameter. Its value is `"global"` or `"us"`. The default has to be a member of `allowed_inference_geos`, the Workspace's list of permitted geos, unless that field is set to `"unrestricted"`. A default of `"global"` next to an allowed list of `["us"]` breaks the rule.

Kwame sends a consistent pair to `POST /v1/organizations/workspaces/{workspace_id}`:

```json
{
  "data_residency": {
    "allowed_inference_geos": ["global", "us"],
    "default_inference_geo": "global"
  }
}
```